A team planning a real estate research assistant lists three needs: query their listings database, edit saved report files, and look up neighborhood news online. They want to know how much code each takes. Claude API tools come in three groups, and each need lands in a different one.

The database query is one of your own tools: the team writes the schema, and their application runs each call. File editing fits the text editor tool, an Anthropic-schema client tool: Anthropic publishes the schema, but the application still runs the call and returns a `tool_result`. News lookup fits web search, a server tool that runs on Anthropic's infrastructure with no handler code. With Claude Opus 5.6 (`claude-opus-5-6`) in the Python SDK, its declaration is short:

```python
tools = [{"type": "web_search_20260209", "name": "web_search"}]
```

The team therefore writes handlers for the first two needs only.